Next Monday, Hannah's team releases a bulk-upload tool for an online marketplace of secondhand furniture. Her director wants some sign within a couple of weeks of whether sellers find it useful.

What she needs are leading indicators. The write-spec skill in Anthropic's product-management plugin defines these as metrics that change quickly after launch, within days to weeks, and it lists six. Adoption rate is the percentage of eligible users who try the feature. Activation rate is the percentage of users who complete the core action. Task completion rate is the percentage who successfully accomplish their goal. Time to complete measures how long the core workflow takes. Error rate is how often users encounter errors or dead ends. Feature usage frequency is how often users return to use the feature.

For Hannah, adoption means sellers who try the tool, and activation means sellers who complete an upload.